**Automatic retries and per-key rate limits**

Claude Code's automatic retries resend requests that meet temporary `429` responses and other transient failures. This behavior matters to administrators maintaining an LLM gateway, the service that forwards developers' Claude Code requests to a model provider. When deciding how large each key's rate limit should be, include these retries in the estimate.